Say someone you trust has published a quiz game from a Claude chat and you want movie questions and a timer. On a Free, Pro, Max, or Ultra plan, you can paste its code into a new chat and tell Claude what to change, leaving their original untouched. This works for legacy artifacts, meaning ones made in a chat before September 16, 2026. Handle the pasted code and content as you would a file from an unknown sender, and skip artifacts from people you don't trust. To get the code, open the published artifact and click "Copy."